Rafael has a long backlog of documents to write and systems to build before big clients will take his fleet maintenance app seriously, and he does not know what to tackle first. Anthropic's Founder's Playbook for AI-native startups recommends a gap analysis for Scale-stage founders. The founder picks their three most demanding prospects, or three ideal customers they would love to sign. They then ask Claude what documentation, SLAs (service level agreements) and support infrastructure an enterprise procurement team at each account would expect to see before signing a multi-year contract, and where the startup currently falls short. The resulting list serves a scheduling purpose: the playbook says to use it to sequence the technical and documentation work across Claude Code and Claude Cowork.